Memory store attachment for Managed Agents sessions works as usual on Claude Platform on AWS whenever the session uses a cloud environment. The Anthropic-operated AWS service makes one exception, for sessions on self-hosted environments, which cannot attach memory stores at all. The refusal arrives early: the request to create the session is rejected, so the problem shows up at session create and not partway through a run. This is one of only three Managed Agents differences from the first-party API.